A product manager named Tomás has a contract-summary tool that is a month away from release. The summaries are uneven, one engineer wants to switch to a bigger model, and nobody on the team has a way to measure whether that would help.

The "Before launch" part of "Introduction to evals", a Claude Academy course at academy.claude.com, matches his situation. Evals are evaluations: tests that measure a model's output on a task. "Before launch" has three lessons, listed in this order:

1. "When to use what model"
2. "Build a minimum viable eval"
3. "Iterate the prompt before you upgrade the model"

Each title lines up with one of the team's open questions. The first addresses model choice, the second addresses the missing measurement, and the third speaks to the engineer's proposal, since its title puts prompt iteration ahead of a model upgrade.